**When the text above the message box vanishes without an error**

Users of Claude Desktop on third-party (3P) may find that their organization's custom line above the message box is gone, with no error message to explain it, and that it later returns. Empty output removes it, as does a run that passes the 10-second limit or ends with a nonzero exit code. The line reappears as soon as a later run succeeds, such as one triggered by the app regaining focus. This is how the app handles a failed or silent run of the status line program set in `sessionStatusLine`.